**The built-in agent toolset and memory**

`agent_toolset_20260401` is the built-in agent toolset of Claude Managed Agents (beta). It includes the file tools an agent uses to read and write a memory store, which is mounted in the agent's environment under `/mnt/memory/`. Add it to the `tools` list passed to `client.beta.agents.create` in the Python SDK. The entry below enables the toolset and sets its permission policy to `always_allow`:

```python
tools=[
    {
        "type": "agent_toolset_20260401",
        "default_config": {
            "enabled": True,
            "permission_policy": {"type": "always_allow"},
        },
    }
]
```